Every Monday, Tunde onboards new hires at a game studio and puts each person into the right workspace of the studio's Anthropic organization by hand. He tracks who is where in a spreadsheet that has drifted out of date, and he wants a Rust program to do both jobs.

Workspace members are managed in the Anthropic Rust SDK through the beta resource `client.beta().organization().workspaces().members()`. Two of its methods share the path `/v1/organizations/workspaces/{workspace_id}/members`:

- `add(MemberAddParams)` sends `POST` to put a member into the workspace and returns a `BetaWorkspaceMember` when awaited.
- `list(MemberListParams)` sends `GET` and returns `Page<BetaWorkspaceMember>`.

Tunde's program calls `add` for each hire, then calls `list` to rebuild the roster. The method that brings someone in is named `add`; this resource has no `create`.